The comps-analysis skill in anthropics/financial-services marks it as critical that Claude add a statistics block after the company data for all comparable metrics, which it lists as ratios, margins, growth rates and multiples. The block has five rows, each an Excel formula. For an example range of B7 to B9, the skill writes them this way:

```
- Maximum: =MAX(B7:B9)
- 75th Percentile: =QUARTILE(B7:B9,3)
- Median: =MEDIAN(B7:B9)
- 25th Percentile: =QUARTILE(B7:B9,1)
- Minimum: =MIN(B7:B9)
```